**Is internet access for Claude's code sandbox all-or-nothing for an organization?**

No, Team and Enterprise owners have four levels to pick from. After enabling code execution and file creation, the feature that lets Claude run code and build files, go to Organization settings > Capabilities and choose one:

- Allow network egress toggled off, so code in the sandbox has no internet access. Connectors and artifacts can still send data.
- Package managers only, for installing software packages.
- Package managers and specific domains, where you add each domain to a whitelist individually.
- All domains, which excludes only Anthropic's legal blocklist and is the riskiest option.

The third level fits an organization that needs a few particular resources without opening everything.